**Writing retry logic for a pipeline built on Claude structured outputs. If a response misses the schema and I resend, can I count the first attempt as free?**

No, don't treat it as free. A response that fails to match the schema in `output_config.format` is a rare case, but you might be billed for that request when it happens. In your cost model, allow for the failed attempt as a possible charge alongside the retry.

To detect the situation, check the stop reason before parsing. On models later than Claude 5.5, a stop reason can tell you when the response didn't match your schema. That check also catches refusals and token-limit cutoffs, which can end a response early.